Teachers in a school district use Claude through the district's Claude Enterprise organization, and their browsing passes through a web-filtering proxy that several neighboring districts also use. The district's owner wants a stolen sign-in to be useless outside school buildings.

The organization's IP allowlist, a beta feature, admits users only from listed IP ranges. Proxies are among the networks to list, so the proxy's public address has to go on it, or teachers whose traffic leaves through that proxy are blocked.

The catch is that the address is shared. An attacker with a stolen sign-in could potentially use it through the same proxy, for example from one of the other districts. The same risk applies to a leaked key. Adding the entry keeps the teachers connected, and the owner should count everyone behind that proxy as being inside the allowed range.